**Creating a variable or a variable group in Zoom Contact Center**

A new variable group in Zoom Contact Center comes from a POST to the groups path, operation `createVariableGroup`, and a new variable comes from a POST one level up, operation `createVariable`:

```
POST /contact_center/variables/groups
POST /contact_center/variables
```

GET on those same paths lists groups (`listVariableGroups`) and variables (`variables`). An existing group is read, updated or deleted at `/contact_center/variables/groups/{variableGroupId}`. An existing variable gets the same treatment at `/contact_center/variables/{variableId}`, through `variableGet`, `variableUpdate` and `variableDelete`.